Tim B., Principal AI Technical Specialist at HubSpot, described a short workflow for the AI enablement hub he built for the blog team with Claude Cowork. He records a Loom video and pastes the transcript, and a skill he built converts the transcript into a formatted walkthrough and links the video automatically. All his reference context lived in a local folder that Cowork could reach directly, so there were no upload loops and no re-establishing of context. He said updates now take as long as it takes to record a Loom.